**Client construction worked fine, then my first Claude API call threw file-not-found. Using Workload Identity Federation with a token file. Why so late?**

The Anthropic SDK opens the file named by `ANTHROPIC_IDENTITY_TOKEN_FILE` lazily, at the moment it performs the token exchange. That file holds the JWT issued by your identity provider, which the SDK trades for a short-lived Anthropic token. A path that doesn't exist therefore shows up as a file-not-found error on the first request.

Verify two things in the environment where the workload runs. The projected-token volume must be mounted, and the variable's value must match the file's real location. For example, if the token is mounted at `/var/run/secrets/anthropic.com/token`, the variable needs that exact path.